**Matching rules for `blockedMarketplaces`**

`blockedMarketplaces`, Claude Code's managed blocklist of plugin marketplace sources, matches more broadly than the `strictKnownMarketplaces` allowlist. For one `github.com` repository, the `git@` form, the `https://` form, a `.git` suffix, and a trailing slash all match a single entry. A `github` entry blocks the equivalent `git` URL, and a `git` entry blocks the equivalent `github` source. The owner in an `owner/*` entry is compared without regard to case. An entry that has no `ref` or `path` blocks every ref and path of the repositories it matches.